Two copy editors at a publishing house split a manuscript. One of them, Lena, has a style-checking routine set up in Claude and wants her colleague Tomás to use the same one this week, without waiting for anyone in management to sign off.

Peer-to-peer skill sharing suits this in a Claude Team or Enterprise organization. A skill is a packaged workflow that Claude can use. Any user can share one with specific colleagues as long as the organization's **Skill sharing** toggle is enabled, and no owner approval is required. The skill shows up in the "Shared with you" section of Tomás's skills list, where it stays off until he enables it. He can use it but can't edit its contents. When the manuscript is finished, Tomás can either disable the skill or delete it from his list.